Every voice command in a smart-thermostat app must end in a device action, so the developer configured the requests to make Claude Sonnet 5 call a tool on each turn. After the switch to Claude Sonnet 5.5, each command fails with a 400.

The cause is forced tool use, meaning a `tool_choice` of `any` or `tool`. Forced `tool_choice` returns a 400 on Claude Sonnet 5.5, one of its five breaking changes from Claude Sonnet 5. Moving up to Opus doesn't avoid it: Claude Opus 5.5 returns the same 400, one of its four breaking changes from Claude Opus 5.

The fix is to remove the forced `tool_choice` from requests to these two models. Because the request no longer compels a call, the app can state in its prompt that commands should go through the tool, and it needs a branch for replies that contain no tool call.